**`trusted_device_revoked` and its `reason` field**

`trusted_device_revoked` is a Claude Compliance API activity type, listed by `GET /v1/compliance/activities`, that records a trusted device being removed from a user's account. (Trusted devices can be used to confirm the user's identity for sensitive actions.) The `TrustedDeviceRevoked` object has a `reason` field that says why the device trust was removed. It holds one of four values: `"org_member_removed"`, `"superseded"`, `"unspecified"` or `"user_revoked"`.